A café owner who also sells bagged coffee thinks her business partner may have placed a restock order last week, but she cannot find the quantity. She wants a reorder number today anyway.

Two instructions in the inventory-planner skill of Anthropic's small-business plugin cover her case. First, Claude always subtracts units already on order, as the formula shows:

```
order_qty = target − stock_on_hand − units_on_order
```

The target is the stock needed for 60 days of selling plus the lead time, at the 28-day sales rate, and inbound units count toward it just as shelf stock does. Second, when the inbound quantity is unknown, Claude says that the number assumes nothing is inbound. The owner therefore gets her figure with that assumption stated, and she knows any earlier order has not been deducted from it.